The clarity-experiment-design skill, included in Automations.app's Microsoft Clarity Skills plugin in the Claude marketplace, designs a controlled UX experiment. Its starting material is aggregate observations from Microsoft Clarity. The design it produces states three things explicitly: the outcomes, the sample assumptions and the guardrails of the experiment.